A case, in an eval (a test that models take), is one input together with its expected answer. Each model under test runs your prompt on every input, and grading every case gives a score. In Claude Academy's Introduction to Evals course, which uses the fictional engineering consultancy Meridian, a case is a monthly project report plus the expected values for its project ID, schedule status and top risk.